A hand-edited text file at an architecture studio records which add-on packages its Claude-powered assistant can use. It has drifted: two uploads are missing, and one line is a guess about what Anthropic provides. The developer wants a command-line script that prints the real inventory, sometimes everything and sometimes only the studio's own uploads.

The Claude API can supply that inventory. The packages are Agent Skills, folders of instructions, scripts, and resources that extend Claude, and the List Skills endpoint returns both kinds in one listing: Anthropic's pre-built Skills and the workspace's custom Skills. To narrow the output to a single origin, the script passes the endpoint's `source` parameter, which filters results by where the Skill comes from.

In the combined listing, Anthropic Skills have short IDs such as `xlsx`, and custom Skills have generated IDs such as `skill_01AbCdEfGhIjKlMnOpQrStUv`.